**First day with Claude in Ruby, and I'm confused. Some examples say `Anthropic::Model::CLAUDE_OPUS_5_6` and others say `:"claude-opus-5-6"`. Which one is correct?**

Both are valid. Enum parameters in the Anthropic Ruby SDK have a "relaxed" type, which means that they take either an enum constant or that constant's literal value. `model` works this way:

```ruby
anthropic = Anthropic::Client.new

anthropic.messages.create(
  max_tokens: 1024,
  messages: [{role: "user", content: "Hello, Claude"}],
  model: Anthropic::Model::CLAUDE_OPUS_5_6
)

anthropic.messages.create(
  max_tokens: 1024,
  messages: [{role: "user", content: "Hello, Claude"}],
  model: :"claude-opus-5-6"
)
```

The difference is in typing. SDK enum constants are "tagged symbols", and passing the constant preserves that tagged type information for Sorbet, the Ruby type checker.